Support tickets at a regional internet provider kept showing complete card numbers. The Claude agent that escalates billing disputes was pasting them from the customer's record into each handoff message, and the developer had started scrubbing the output by hand.

Anthropic's "Payments, account numbers, and financial records" system prompt block opens with three sentences written for this behavior:

```text
Do not copy full account numbers, full card numbers or full government ID numbers into files, messages or notes unless the task needs them in full. Check who will read the result before you include any of these. Use the last four digits where a reference is enough.
```

Under these instructions, a handoff that only has to identify a card refers to it by its final four digits, and Claude considers the reader first. Anthropic recommends copying the whole block exactly. It guides Claude without enforcing anything.